Which API does an application on Amazon Bedrock (bedrock-runtime) use to learn a Claude prompt's approximate input token total ahead of time? Messages API token counting is offered on that platform through an API of Amazon Bedrock's own, named `CountTokens`. Its model coverage there is limited. An application running Claude Haiku 4.5, Claude Sonnet 4.6, Claude Opus 4.5 or Claude Opus 4.6 can use it, and one running a different Claude model on bedrock-runtime cannot.